Sofia does video post-production at a studio that keeps its render scripts on a shared drive on the office network. She wanted Claude Code to work on those scripts alongside her local project, so she tried adding the share's address as another folder for the session. Claude Code declined with a message ending in `is a network path, which cannot be added as a working directory`.

A working directory is a folder that Claude Code works in, and Claude Code does not accept a network path in that role. Checking the spelling or trying again with the same address won't change the outcome, because the refusal is about the type of path. Sofia needs to give Claude Code a location that isn't a network path. The warning applies across the CLI, the Desktop app and cloud sessions.